**Keeping off MCP bundles that come packed in plugins**

Ingrid, who runs IT for a university lab, did not want the MCP bundles that plugins carry inside them to run in Claude Desktop. She had never turned desktop extensions on, and she assumed that leaving the setting blank would be enough.

It isn't. As of Claude Desktop v20.10192.0 (2026-12-29), where tasks run on the user's computer, keeping off the MCP bundles that plugins pack required one of two managed configuration settings:

- `isDesktopExtensionEnabled` set to `false`. Leaving it unset isn't enough.
- `isDesktopExtensionSignatureRequired` set to `true`.

Either one keeps these bundles off, signed ones too. Ingrid writes an explicit `false` for `isDesktopExtensionEnabled` into her policy.

This rule covers only tasks that run on the user's computer. Elsewhere, the key `isLocalDevMcpEnabled` decides.